A sailing weather briefing service on the Claude API now has two fast setups picked from a long comparison, and its developer is ready to paste the timings into an email and call the work finished. In a measured latency search, which weighs many speed changes on an eval, two stages still follow that choice. The two picks are the search's results: the fastest eligible setup costing no more per task than today's, and the fastest within the cost limit. First, each kept change is taken out of a result once, to reveal that change's share. Second, both results are re-run in a fresh full pass, meaning one interleaved run over the eval that includes the current setup as the baseline. The email should carry the numbers from that fresh pass, because those are the ones the search reports.